Work that runs for minutes or hours, pauses, and later picks up again needs its state held somewhere. Claude Managed Agents, Anthropic's agent harness in beta, holds it on the server side: the conversation history, the state of the sandbox and the outputs are all kept there. A session, meaning one running instance of an agent, can last a long time and resume cleanly after a pause. This statefulness is a deliberate part of the design.